The process-letter skill belongs to the Investment Banking plugin in Anthropic's GitHub repository anthropics/financial-services, where it is defined in `plugins/vertical-plugins/investment-banking/skills/process-letter/SKILL.md`. It drafts process letters and bid instructions for sell-side M&A (mergers and acquisitions) processes. Its coverage spans three areas: instructions for the initial indication of interest (IOI), final bid procedures, and the logistics of management meetings.